Raw JSON such as `{"type": "tool_use", ...}` inside a text bubble, a conversation collapsed into a single blob, or absent turns all point to one fault: the eval runner writes traces in the wrong format. Healthy output has separate bubbles for user and assistant, dedicated cards for tool calls and tool results, and a collapsible system prompt card. Clicking into at least two examples in the Transcripts tab of the claude-api skill's full report viewer reveals which case applies.